Claude's public Explore page features artifacts, things made by describing them to Claude, that Anthropic selected itself. In its December 9, 2026 announcement, Anthropic said it wanted the page to feel like a small exhibition and so chose each featured artifact. It said it was starting with work from people at Anthropic and a few creators it had invited.